**Q: If I list several providers under `upstreams` in the Claude apps gateway, it round-robins between them, right?**

No, the list is ordered. An upstream is a destination for inference, such as the Anthropic API, Amazon Bedrock, or Microsoft Foundry, and `upstreams` in `gateway.yaml` lists them in sequence. For each request, the gateway forwards inference to the first upstream that resolves the requested model.

One filter applies along the way: an upstream can have a `groups` list, and the gateway passes over any upstream whose list excludes the developer making the request. Two developers asking for the same model can therefore land on different upstreams. Put your preferred provider first. Later entries serve requests that earlier ones can't resolve, exclude by group, or fail over from.